British spelling is non-negotiable for a railway heritage magazine digitising its back issues into web articles. The rule sits in the main agent's instructions, yet "color" and "center" turn up in a scattering of pieces.

Those pieces were written by agents in a dynamic workflow run on Claude Managed Agents (beta), and the workflow writes their prompts. For a rule that must reach all of them, the system prompt can demand it be passed on verbatim:

```text
State this to every agent word for word: use British spelling throughout.
```

Fixed wording makes the handoff checkable. After applying the change with `agents.update()` and finishing a run in a new session, ask the agent to print the workflow, then search it for "use British spelling throughout". That request is a paid turn, and the printout is the agent's own copy, since no endpoint returns the workflow.